**Q: An eligible customer of ours resells a Claude-powered product to their own users. All of that traffic gets ZDR, correct?**

Not all of it. When an eligible end customer (a customer of yours) serves Claude to their own customers, only their internal use can get zero data retention (ZDR). Send their other requests through the workspace with 30-day retention.

That follows the general split for the models that your Platform Zero Data Retention terms cover. Requests for eligible end customers go through a workspace with ZDR. Requests for end customers who aren't eligible go through a separate workspace with 30-day retention. This customer therefore uses both: internal requests in the ZDR workspace, and requests serving their users in the 30-day one.